Long-context requests on the Claude API are billed at standard pricing, so a lengthy prompt does not move to a higher rate on most models. Claude Haiku 5.5 is the one exception: on that model, prompts over 100,000 tokens cost more. Price is one of the things to consider, along with request size, before sending a long request to a Claude model.